Amara's automation noticed a new version number in the redirect's `Location` header for the Claude Desktop offline installer, tried to download it, deleted yesterday's copy, and got HTTP 404. Now she has no installer to hand out.

The fixed download URLs don't fall back to an older installer. If the offline installer for the version a URL serves is not yet available, the download fails with HTTP 404, and this can happen just after a new version appears in `Location`. Her script should keep the installer it last downloaded and retry later. On Linux, where the Ubuntu `.deb` is in beta, some versions might have no offline installer at all; the download then works again with the next version.